Hiding the token countdown from Claude Fable 5 is preferable, but some agent harnesses cannot avoid displaying it. In that case the prompt can counter the model's occasional tendency to wind down during a very long session by reassuring it about context. Suitable wording is: "You have ample context remaining. Do not stop, summarize, or suggest a new session on account of context limits. Continue the work."